Ahead of a lab meeting, a principal investigator asks a rotation student to show whether the new libraries are complex enough and whether signal is enriched at transcription start sites. The student does not know where the pipeline put those plots. The nf-core/atacseq 2.1.2 reference in the bio-research plugin (anthropics/knowledge-work-plugins) lays out the results folder, and this part of it answers the question:

```
results/
├── deeptools/
│   ├── plotFingerprint/         # Library complexity
│   └── plotProfile/             # TSS enrichment
└── multiqc/
```

`deeptools/plotFingerprint/` shows library complexity, and `deeptools/plotProfile/` shows TSS (transcription start site) enrichment. The results also include a `multiqc/` folder. The student takes the first plot from `plotFingerprint/` and the second from `plotProfile/`.